A student's interview answers have to end up in a file that Anthropic's law-student plugin can read later. The template at `${CLAUDE_PLUGIN_ROOT}/CLAUDE.md` supplies the scaffold of headings, and the finished practice profile must contain `## Who's using this` and `## Available integrations`. It is written to `~/.claude/plugins/config/claude-for-legal/law-student/CLAUDE.md`, and any missing parent directories are created along the way. This work is done by the `cold-start-interview` skill in the claude-for-legal repository.